The computer use tool and the browser use tool follow stricter rules than general parallel tool use in the Claude API, where the developer picks the execution order. When Claude returns several of their member tool calls in one turn, called a batch action, the application runs them sequentially in the order they appear and stops at the first failure. Each of the two tools defines the exact text to return for the calls that get skipped.